**Is the connector URL our internal server address?**

*The route in our proxy config is `docs: http://docs-mcp.example.corp:8080`, and the server answers on `/mcp`. Our Owner asked for "the connector URL." Do I send the internal one?*

Send the tunnel address. For an MCP server behind an MCP tunnel in Claude Enterprise, the connector URL joins the server's tunnel hostname and its path. With a `docs` route and a tunnel domain of `abc123.tunnel.anthropic.com`, that gives `https://docs.abc123.tunnel.anthropic.com/mcp`.

If the connector will use **Tunnel OAuth configuration**, the setting that holds the OAuth URLs, the Owner needs more than the URL. Include the values you collected (issuer, endpoints, scopes), say which authentication settings to choose, and add the OAuth client ID if you have one.